Outputs longer than the 128K-token limit of the synchronous Messages API are possible on Claude Opus 4.6 through a beta feature of the Message Batches API, which raises the ceiling to 300K tokens. Eight other models share the feature: Claude Opus 4.7, Claude Opus 4.8, Claude Opus 5, Claude Opus 5.5, Claude Sonnet 4.6, Claude Sonnet 5, Claude Sonnet 5.5 and Claude Haiku 5.5. The beta header that enables it is `output-300k-2026-03-24`.